**Q: When the `data-consolidate` skill in Claude for Manufacturing says how many rows joined, where does that number come from?**

It comes from code. Step 7 of the skill's workflow, in Anthropic's Claude for Manufacturing plugin, tells Claude to count in code every figure that the data quality report states, and to put each one in the figures block defined by `../../shared/computed-figures.md`. The figures covered are rows in, rows joined, matched exactly, matched after normalization (the cleanup of key spellings before comparison), rows awaiting a proposed fix, records per mismatch class, rows per integrity flag, and actuals rows flagged `probable_standard`. That last flag marks operation actuals that look like the ERP posting the routing's standard time instead of real shop time.